An internal auditor compares what a claims screen first flagged with what it finally reported. She wants to know which differences are permitted: fewer findings, weaker ones, new ones, or changed amounts.

In the fraud-detection skill of Anthropic's anthropics/healthcare repository, the limits are set per stage. The Adjudicate stage, where an agent reviews each finding that requires judgment, may dismiss or downgrade a finding, and it must give an auditable reason. It never adds a finding and never changes a finding's dollars. The Synthesize stage, where one agent per provider writes the investigator narrative, produces separate, clearly marked model output. Those narratives never introduce a number that the deterministic floor, the scripted detection layer, did not compute.

She can check this against the stage snapshots in the run directory: `referrals.detect.json`, `referrals.adjudicated.json` and `referrals.final.json`.